A project coordinator left Claude running a long follow-up job and came back to find three reminder emails already sent, one attempt refused, and no confirmation shown.

Her administrator had set `outlook_send_mail` to `allow` in the `toolPolicy` of Claude Desktop's local Microsoft 365 connector, and her task ran in Auto mode, which tasks offer only if `autoModeEnabled` is `true`. When a send tool, `outlook_delete_event`, `outlook_respond_to_event`, or `outlook_set_vacation` is set to `allow`, Auto mode's safety classifier checks each of Claude's calls in such a task:

* A call that passes runs without a prompt, so Claude can send an email that nobody has read.
* A call that doesn't pass is refused.
* After the classifier refuses several calls in a row, Claude asks the user.

In Manual or Accept edits tasks and in Chat, the same `allow` means no prompt and no check.